A chess-coaching site wants a "why this move?" box that shows the reasoning behind Claude's advice. The streaming handler receives reasoning events, yet every one of them holds an empty string. The developer assumes the handler is dropping data.

The handler may be fine. On the Claude Messages API, what `thinking_delta` events contain depends on the thinking `display` value. With `display: "omitted"`, each `thinking` block streams one or more of these events, and all have an empty `thinking` string. With `display: "summarized"`, they carry a summary of the thinking:

```json
{
  "type": "content_block_delta",
  "index": 0,
  "delta": {
    "type": "thinking_delta",
    "thinking": "Let me solve this step by step..."
  }
}
```

The box needs `"summarized"`. One exception affects timing: on Claude Opus 5.6 and Claude Sonnet 5.6, summaries don't stream while Claude thinks. A block's summary, if it gets one, arrives after its thinking ends.